Over the weekend, a hotel group switched its identity provider (IdP), the system that handles employee sign-in. On Monday not one person can get into claude.ai. The group is midway through moving from Claude Enterprise to Claude Desktop on 3P, and a junior technician is about to report the lockout from his own mailbox.

When nobody can sign in to claude.ai after an IdP change, the contact is Anthropic Support, and the message should come from an Owner's or Primary Owner's email address. The technician should hand the report to someone in one of those roles. For the rest of the migration, changes to the claude.ai SSO connection and SCIM directory are best postponed until the last history import or scheduled between waves of users.